**Q: Isn't the quality register record in the claude-for-manufacturing plugin just the NCR contract under a second name?**

No, they are two separate contracts with different jobs. The NCR contract, `ncr.md`, defines the nonconformance report that one skill hands to another: `ncr-writeup` emits it and `root-cause-capa` consumes it. The quality register record defines the register's row, which the Quality Register dashboard reads. The plugin keeps them apart so that `ncr.md` stays stable. A register row copies only the few NCR fields that the register shows, such as `ncr_ref`, `site` and `approval_state`, and then adds the fields that only a register needs.